**Q: I assumed MCP had its own `.well-known` suffix for auth server metadata, something with "mcp" in the name. What is it?**

There isn't one. The Model Context Protocol (MCP) specification, version 2026-07-28, does not define an application-specific well-known URI suffix. To discover authorization server metadata, the document from which a client learns an authorization server's endpoints and supported capabilities, MCP relies on the default suffix from RFC 8414 Section 3.1, which is `oauth-authorization-server`. For an issuer at `https://auth.example.com`, that produces:

```
https://auth.example.com/.well-known/oauth-authorization-server
```

Clients don't stop at that URL, though. They MUST also be ready to try the OpenID Connect Discovery 1.0 `openid-configuration` endpoints.